A pet-accessories seller runs short-video ads and search ads, and she wants to know whether this week's spending did better than last week's. The growth-pulse skill in Anthropic's Small Business plugin handles her two platforms differently.

For TikTok Ads it uses the native connector. It calls `advertiser_info_get` first to confirm the account, then `report_integrated_get` at campaign level for the last 7 days and the prior 7, pulling spend, impressions, clicks, results and cost per result. The reads and traps are the same as in the plugin's `ad-manager` skill, and growth-pulse tells Claude to read that skill before the first call.

Google Ads is not wired into growth-pulse, since its connector lives on `ad-manager`. For her search ads, growth-pulse asks for a CSV export instead.